**Files API routes for upload, list, delete?**

The Claude Files API handles these three operations on the `/v1/files` path:

```
POST   /v1/files             UploadFile
GET    /v1/files             ListFiles
DELETE /v1/files/{file_id}   DeleteFile
```

Uploading and listing share the collection path and differ only in HTTP method: `POST` uploads a file, and `GET` lists files. Deleting targets a single file, so its path includes the `file_id`. The Files API is out of beta, which means no `anthropic-beta` header is needed. Requests still require an `anthropic-version` header (for example `2026-10-21`) and an API key, sent in `x-api-key` or as `Authorization: Bearer <key>`.